`vault_ids` is an array on `POST /v1/sessions` in Claude Managed Agents (beta). It attaches vaults to the session, and it is how a session supplies credentials for an MCP server that its agent declares. A vault here contains credentials for the MCP server's URL and has an ID such as `vlt_abc123`.

```bash
curl -X POST https://api.anthropic.com/v1/sessions \
  -H "Content-Type: application/json" \
  -H "x-api-key: $ANTHROPIC_API_KEY" \
  -H "anthropic-version: 2026-10-21" \
  -H "anthropic-beta: managed-agents-2026-04-01" \
  -d '{
    "agent": "agent_abc123",
    "environment_id": "env_abc123",
    "async_tools": { "type": "enabled" },
    "vault_ids": ["vlt_abc123"]
  }'
```